Hana has spent a week on how people get into meetings from her language school's Mac app. A teammate asks what the app does when a student drops out early or the teacher closes the class, and she realizes she wrote nothing for either case.

The Zoom plugin in Anthropic's knowledge-work-plugins repository covers this gap in its macOS Meeting SDK Join/Start Pattern example. The numbered steps there describe joining as an attendee and starting as a host, and a guardrail deals with the exit: "Explicitly handle leave/end transitions for cleanup." It names two transitions, leaving a meeting and the meeting's end, and it gives cleanup as the purpose of handling them. Hana adds explicit handling for both to her app, so that cleanup runs when a student leaves and also when the class ends.